"Session-local override" is the term for what `sessions.update()` does to `agent.tools` and `agent.mcp_servers` in Claude Managed Agents (beta). An agent is a persisted, versioned object under `/v1/agents`, and a session refers to it by ID. When the update changes tools, MCP servers or permission policies on an `idle` session, the effect is confined to that session. No new agent version is created, and nothing propagates back to the agent object.